Release manager Oleg has a pull request whose sign-off check is missing an answer from one of its automated evaluations. He has been refreshing the page and guessing at causes in team chat.

Claude Approvals, the check on GitHub pull requests that reports who still has to approve, records this information for its classifiers. In Claude's comment on the pull request, Oleg opens **Classifier results**. It shows the state of each classifier run and the reason for a missing answer. The reason may be that a run reached its budget, or that a run had more to read than one run can handle, as with a large diff.

His second stop is the title of the **Claude Approvals** check. Titles about a classifier, such as **A classifier definition is not valid** or **A classifier reached its run limit**, each have their own next step.